A developer building a recipe-planning assistant on the Claude API wants short answers for quick questions and long ones for weekly menus. She has frozen `max_tokens` and `effort` for each conversation, because she worries that changing them mid-chat will invalidate the thinking blocks she sends back to Claude Opus 5.6.

The freeze is unnecessary. On models with preserved thinking, such as Claude Opus 5.6, each request that returns thinking blocks gets a prefix check, which tests whether the content before a block still matches what was there when Claude produced it. That check compares only `system`, `tools`, and messages. Parameters like `model`, `effort`, `max_tokens`, `tool_choice`, `metadata`, and `thinking.display` are outside the comparison, so changing them doesn't fail it. She can raise `max_tokens` for a menu and lower it for a quick question, while sending the same system prompt, tools, and earlier messages.